Kenji is building a customer portal for a furniture maker, where buyers will talk to a designer by video without leaving the site. Before writing the front end, he wants a list of the values that the embedded Zoom meeting will need.

Embedding is done with the Zoom Meeting SDK, which covers embed, join and start flows. The REST API skill of the Zoom plugin, a partner-built Claude plugin in Anthropic's knowledge-work-plugins repository, says Meeting SDK integrations generally use four inputs:

- `meetingNumber`, the meeting id
- a Meeting SDK signature, generated server-side
- `role`, which is 0 to join and 1 to start
- the passcode, if the meeting requires one

Since the signature is generated on the server, Kenji plans server code for it alongside the browser work. The meeting number is the identifier that the Zoom REST API typically returns as `id` when a meeting is created.